Changing what Claude is told about a Java tool means editing its input class, because the Claude API's tool runner (beta) takes its tool definitions from what the Java SDK derives from that class. The tool name is the class name in snake case, so `CalculateSum` appears as `calculate_sum` and `GetWeather` as `get_weather`. Wording for a parameter is set on its public field with `@JsonPropertyDescription`, and wording for the tool overall is set with `@JsonClassDescription`. The package for both is `com.fasterxml.jackson.annotation`.

```java
@JsonClassDescription("Get the current weather in a given location")
static class GetWeather {
    @JsonPropertyDescription("The city and state, e.g. San Francisco, CA")
    public String location;
}
```